**`promptBorder` and `bashBorder` theme tokens in Claude Code**

`promptBorder` sets the color of the input box border in Claude Code. `bashBorder` sets the color of that same border while you are entering a shell command with the `!` prefix. Both tokens are keys in the `overrides` object of a custom theme, which is a JSON file kept in `~/.claude/themes/`:

```json
{
  "base": "dark",
  "overrides": {
    "promptBorder": "#6b7280",
    "bashBorder": "#f472b6"
  }
}
```